To color the active speaker indicator in Zoom Meeting SDK Web Component View, set `strokeColor` inside the `customize` object of `client.init()`. The Zoom plugin's skill in Anthropic's knowledge-work-plugins repository places it under a key spelled `activeSpaker`. Putting an extra button on the meeting toolbar takes an object with `text`, `className` and an `onClick` handler, and such objects go into the array `customize.toolbar.buttons`.

```javascript
await client.init({
  zoomAppRoot: element,
  customize: {
    activeSpaker: { strokeColor: '#00FF00' }
  }
});
```